A finance systems analyst wants a cost-reporting bot to hold the billing role in a workspace. She is filling in a dropdown of roles for her provisioning tool and has listed billing among them.

That entry has to go, because service accounts cannot hold the `workspace_billing` role. In the Claude API's beta Add Workspace To Service Account method (`POST /v1/organizations/service_accounts/{service_account_id}/workspaces`), the `workspace_role` body parameter has the type `BetaNoBillingWorkspaceRole` and accepts four values:

- `workspace_admin`
- `workspace_developer`
- `workspace_restricted_developer`
- `workspace_user`

One detail can mislead her. The `workspace_role` field in the response uses the wider `BetaWorkspaceRole` type, whose list does include `workspace_billing`. The dropdown should be built from the request type, so the reporting bot gets one of the four roles above.